Dreaming is a feature of Claude Managed Agents on the Claude Platform, introduced by Anthropic at Code w/ Claude SF 2026. It is a scheduled process that reviews past agent sessions, surfaces patterns, and curates memory so that agents improve between runs. Recurring mistakes, shared workflows, and team preferences get pulled into a more useful memory store.